# Memory stores on Amazon Bedrock and how they are updated

In Claude Managed Agents on Amazon Bedrock, a memory store is a named container for agent memories. Its object type is `memory_store`. A session is given a store by listing it among the session's resources, through `resources[]`.

A store that already exists can be edited with a beta endpoint:

```
POST /anthropic/v1/memory_stores/{memory_store_id}
```

The path parameter `memory_store_id` selects the store. Store IDs have the form `memstore_...`, as in `memstore_01Wf3kQ8tZxB2mVr7HcJ4aNd`. The request body has three parameters, `name`, `description` and `metadata`, and all three are optional.

Archived stores cannot be updated. If the ID in the path belongs to an archived store, the request fails with HTTP status 400.

A successful call returns a `BetaManagedAgentsBedrockMemoryStore` object. An example 200 response carries eleven fields: `id`, `archived_at`, `backend`, `created_at`, `created_by`, `description`, `metadata`, `name`, `resource_arn`, `type` and `updated_at`. The `type` field holds `"memory_store"`.

Two of those fields are nested objects in the example:

```json
{
  "backend": {
    "type": "managed"
  },
  "created_by": {
    "arn": "arn:aws:iam::111122223333:role/ExampleRole",
    "role_id": "AROAEXAMPLEID",
    "type": "role_actor"
  }
}
```

Here `backend` has the single field `type` with the value `"managed"`. The `created_by` object points to an AWS IAM role: `arn` gives the role's ARN, `role_id` gives its ID, and `type` is `"role_actor"`.